**Q: What fields go in the personalization file for Anthropic's HR Plugin?**

The file is `settings.local.json`. Its template has three top-level values, `company`, `headquarters` and `employeeCount`, plus two objects. The `benefits` object holds `healthInsurance`, `pto` and `parentalLeave`, and the `compensation` object holds `currency`, `equityType` and `vestingSchedule`. This is the template from the HR Plugin's README:

```json
{
  "company": "Your Company",
  "headquarters": "City, State",
  "employeeCount": 500,
  "benefits": {
    "healthInsurance": "Provider Name",
    "pto": "Unlimited / X days",
    "parentalLeave": "X weeks"
  },
  "compensation": {
    "currency": "USD",
    "equityType": "RSU / Options",
    "vestingSchedule": "4 years, 1 year cliff"
  }
}
```

Without this configuration, Anthropic's HR Plugin asks you for the information interactively.